A changed file called `.env` or `password.txt` is enough for Claude Code to leave the commit to you when you run `/ship` to open a pull request, because the check goes by file name. What you do next depends on the contents. A file with a real secret gets set aside, for instance with `git stash push -u -- <file>` in your shell. With a harmless file, you make the commit yourself, on a non-default branch. The message reads `By its name, this file may hold secrets`, or for several files, `By their names, these files may hold secrets`.